**When a classifier should not label pull requests**

A repository where a `safe-to-test` label starts a workflow with your secrets is at risk if a Claude Approvals classifier can add labels. After a maintainer vouches for a fork's commit, text in that pull request could steer the run into applying it, and anything that reads labels can act on it. Wherever a label gates a merge, deploy, or workflow, leave `labels` out of `tools` in `def.yml`. Elsewhere, the entry below lets a run apply up to 8 existing labels, excluding names that begin with `approvals:` or `claude-`, and remove its own. Claude Approvals is a Team and Enterprise public beta.

```yaml
tools: [labels]
```